While wiring up a construction-estimating product, a developer pasted her MCP server's full address, `http://10.0.3.7:8080/mcp`, into the proxy's routing table. The configuration was refused on load with this message:

```
invalid upstream (must be scheme://host:port)
```

The proxy for MCP tunnels on Claude Platform (research preview) accepts exactly one shape for each value in its `routes` map: `scheme://host:port`. A path is rejected at config load, and the port is mandatory, so `http://10.0.3.7` is not valid either. The corrected entry is:

```yaml
routes:
  estimates: http://10.0.3.7:8080
```

A bare key such as `estimates` requires the `tunnel_domain` field to hold the tunnel's base domain. The `/mcp` part belongs in the request instead, since the proxy matches on hostname alone and forwards the request path and query string to the server unchanged.